A craft brewery tracks kegs and deliveries in a Ruby app. Its developer wants Claude to answer stock questions by calling the app's own lookup functions, and goes looking for a ready-made agent-building kit to add to the project.

The Agent SDK is not yet available for Ruby, so the plan can't depend on it. Ruby code reaches the Claude API through the Anthropic Ruby SDK, the `anthropic` gem. For work that involves tools, that SDK has a tool runner, reached through `client.beta.messages.tool_runner()`, where `client` comes from:

```ruby
require "anthropic"

client = Anthropic::Client.new
```

The tool runner is in beta, which is reflected in the `beta` part of its path. Ordinary requests go through `client.messages.create` on the same client.